**We're on Claude Enterprise and want uploaded files screened, the same way our security server screens prompts. Is that fully released?**

It exists, but it is in beta. The capability is called file checks, and it belongs to Inference hooks, the feature that sends content to your organization's AI security server and holds it for an allow or deny verdict before Claude processes it. By default, Inference hooks check prompts and tool calls. File checks extend that inspection to uploaded files and their Microsoft Purview sensitivity labels (MIP labels).

Since file checks are part of Inference hooks, they carry the same access limits. Only Claude Enterprise organizations have them, and configuration takes the `organization:manage` permission, which the Owner and Primary owner roles hold and the Admin role lacks.